**Q: As a consultant I feel a Claude API cost review has to end with at least one diff, or the client got nothing. Should I pad it with a small tweak?**

Don't manufacture a lever. A Claude API cost-optimization pass has two deliverables: the cost profile and plan, and the changes. When no lever clears the ranking floor (the minimum a candidate must reach to be worth ranking), the changes deliverable is simply "no changes recommended". The workflow counts that as a successful outcome, and you should say it plainly.

Your client still receives the first deliverable: the scope, quality bar and baseline, the token profile, and the levers you skipped with the reason for each. The closing next-step section can carry the same words, "no changes recommended".